The inbox skill, which drafts email replies for Anthropic's business development reps in Claude, has three parts, as John Albert described on August 7, 2026. The first is a thin system prompt. The second is the team's sales knowledge base, supplied as context and used as the source for product facts. The third is a profile of the rep's writing style. Each rep creates that voice profile with a voice skill that reads through documents, messages, and emails the rep has written.